**Can Rockhopper MCP fix a broken formula in one of my SharePoint spreadsheets for me?**

No. Rockhopper does not edit cell data or formulas directly. Rockhopper MCP, the integration listed in the Claude marketplace, lets an AI assistant retrieve versions, change history and approval status, and handle reviews and comments, but changing the contents of a cell or formula is outside what Rockhopper does.

SharePoint is a supported location, though. Rockhopper MCP works on files from Microsoft OneDrive, SharePoint or Google Drive, on the condition that they are enrolled in your Rockhopper workspace. Once your spreadsheet is enrolled, the assistant could show you what changed in it between versions, down to the cell.